**Q: When my Claude Code hook rejects an MCP server's question, I echo an explanation to stderr so that teammates understand. They say they've never seen it. Is it going to the server instead?**

It reaches neither of them. When an `Elicitation` hook (the hook Claude Code runs when an MCP server requests user input) declines a request, the user doesn't see why and the MCP server doesn't either. Claude Code doesn't show the hook's stderr, and it doesn't show a `reason` field from the hook's JSON output, so moving the explanation there won't help.

The server simply receives `decline`, whether the hook returned `"action": "decline"`, exited with code 2, or printed `"decision": "block"`. Your teammates will need to learn about the hook's rules some other way.